A Compliance Access Key is the credential that the Security posture results endpoint of Claude Platform's Compliance API requires. The key must cover the organization being read and hold one of two scopes, `read:compliance_org_data` or `read:org_audit`. Its reach depends on the kind of key: a key for the parent organization can name any linked organization in the request, while a key for a single organization can name that organization and no other.